**EFS workspace creation without Legacy ZDR**

For Enterprise Frontier Safeguards (EFS, beta) on Claude Platform on AWS, an organization with no Legacy Zero Data Retention (ZDR) arrangement begins on the Workspaces page. Create the workspace there and leave the **Enterprise Frontier Safeguards** card unselected. The card depends on your bucket, which is added after the workspace exists. Hold all requests to the workspace until EFS is turned on for it.